Claude's PowerPoint and PDF Skills are described as very reliable for complex content in the Claude Cookbook notebook "Claude Skills for financial applications" (October 15, 2025), which is based on its authors' testing and configured for `claude-sonnet-5-5`. The Excel Skill gets different guidance there: when a dashboard is complex, the notebook advises creating several focused workbooks instead of one complex file.